Counting all Slack-originated sessions in a Claude Code self-hosted environment (public beta, Team and Enterprise plans) takes a regex rather than an exact match. The runner, which runs cloud sessions on your machines, labels its Prometheus session counters by origin, and Slack has two spellings: underscores in `claude_in_slack` and hyphens in `claude-in-slack`. Which one a session gets depends on the Slack integration that created it. This selector on the `client_platform` label covers both:

```
{client_platform=~"claude[-_]in[-_]slack"}
```